Connectors are tools that expand Claude's reach. They do two things for a user of Claude. First, they make information gathering seamless. Second, they can give Claude the ability to perform actions right inside the tools where the user's work is happening. A connector is therefore relevant both when Claude needs to collect information and when the goal is for Claude to act within a tool that the person already works in.